**Q: Made a fresh sandbox account for my Claude connector's Verified review. OK to hand it over empty?**

Fill it with sample data first. Verified review for the Claude connectors directory includes a hands-on test, and reviewers need to exercise your connector's real functionality. That means listing real records, searching real data, and exercising write tools on real resources. An empty account gives them no records to list and no data to search.

Keep using a test or sandbox account for this, not a real customer account. If your connector needs sign-in, a reviewer emails you to ask for test access, and the credentials shouldn't go in the developer portal. This preparation applies to Verified review, since Community listings don't need a test account.